`agent.ID` and `agent.Version` are read from the object that `client.Beta.Agents.New` returns in the Go SDK for Claude Managed Agents; they give the agent's identifier and its version number. The object returned by `client.Beta.Sessions.New` likewise offers `session.ID` and `session.Status`. The agent's two values can be fed into session creation to select that version.

```go
fmt.Printf("Agent %s, version %d\n", agent.ID, agent.Version)
fmt.Printf("Session ID: %s, status: %s\n", session.ID, session.Status)
```